**Q: Our Claude Enterprise MCP tunnel is already at its maximum number of tunnel clients. Can I still change the connect token on the Docker Compose host?**

A: Not until the tunnel is below its tunnel client limit. The Docker Compose method starts a second tunnel client for a short time: that client reads the new connect token, and the old client is removed once the new one has authenticated. The tunnel therefore needs room for the extra client.

A second requirement is to run every step in one shell. The steps set the shell variables `OLD` and `NEW` to identify the two clients, and the later commands read those variables.